One dependable choice, one chosen to delight, and one at a lower price make up the spread that the shopping agent in Anthropic's commerce-agents repository is told to include when a customer is buying for another person. The agent uses this combination where a spread helps, not in every shortlist. It is specified under "When the item is for someone else" in the `search-discovery` skill.